**K–2 non-negotiables in the ELA reference of `k12-lesson-plan-creation`**

The K–2 non-negotiables are three fixed rules for foundational literacy lessons in `k12-lesson-plan-creation`, a skill included with Claude for Teachers. The first is no three-cueing, meaning no picture, context or first-letter guessing to identify words. The second is that phonics practice uses decodable text, not leveled or predictable text. The third is that the read-aloud is instructional, built on complex, content-rich text chosen deliberately.